A message like "Can't use Stripe" on a Claude-made Home Screen widget means it needs an unavailable app. Most finance, health, and fitness apps are in that group, among them Stripe, QuickBooks, TurboTax, Credit Karma, and Strava, although a self-added connector, a website, or an email can still carry such information. Zapier, Square, Amazon Selling Partner, Claude Data, connectors that start Claude Code sessions, and Claude Docs documents and sheets are also excluded, while Google Sheets works. These limits apply to custom widgets in Claude for iOS, a beta on Pro, Max, and Ultra.